A developer who wants to structure a prompt, add examples to it, and connect external tools, all while testing API calls interactively, has a dedicated space for that work in the Anthropic Console. Anthropic calls that space the Workbench. Among the Console's tools for writing, evaluating, and optimizing prompts, it is the one Anthropic lists for the writing step.